Kenji supports an engineering team whose machines still carry a Claude Code build older than v2.1.222. A new hire's first launch hangs on `Checking connectivity...` and eventually fails, while colleagues behind the same company proxy get model responses normally. The team's proxy URL begins with `https://`.

This matches how older versions ran the first-run connectivity check, the test of `api.anthropic.com` and `platform.claude.com` that precedes sign-in. Before v2.1.222, the check used a different proxy transport from API requests and had no timeout. Behind a proxy URL with the `https://` scheme, it could stall indefinitely and then fail, even though API requests through that proxy succeeded.

From v2.1.222, Claude Code sends the check through the same proxy configuration as API requests and limits each probe to 10 seconds. Kenji can bring the new hire's install up to date:

```bash
claude update
```